**Reference: which organization to turn to when building a child safety program on Anthropic's API**

Anthropic leaves the choice of vendor or program to the developer and mandates none. A workable program depends on the kind of platform, how large it is, where users can engage with, submit or generate content, and which jurisdiction applies, so there is no one correct architecture. The organizations below offer resources that many platforms use as a starting point.

**For design principles: Thorn and All Tech Is Human.** They published Safety by Design for Generative AI, a set of principles and practical mitigations for preventing child sexual abuse across the develop, deploy and maintain phases of an AI product. Anthropic is a signatory, takes a Safety by Design approach to child safety itself, and reports on its progress in the Transparency Hub. It encourages developers building on its models to consider the principles for their own safeguards.

**For reporting in the United States: NCMEC.** The National Center for Missing & Exploited Children operates the CyberTipline. US-based platforms that have actual knowledge of apparent CSAM (child sexual abuse material) are legally required to report there. Platforms can register with NCMEC to gain access to the CyberTipline reporting system, and NCMEC publishes additional legal resources on reporting obligations.

**For reporting elsewhere: local rules and INHOPE.** Platforms operating in other jurisdictions should consult their local reporting requirements. INHOPE maintains a directory of national hotlines.

None of these references amounts to legal advice or to an endorsement by Anthropic.